**Inheritance via `allOf` plus `$ref` returns a 400. Expected?**

*My generator emits a base `$ref` and an extension object inside one `allOf`. It's a standard pattern everywhere else.*

It's expected in Claude's structured outputs. When an `allOf` lists two or more schemas and any of them directly contains `$ref`, `anyOf` or another `allOf`, the Claude API returns a 400 error. Your base-plus-extension pair meets that condition: there are two schemas, and one directly holds a `$ref`. A second failure case is conflict between the listed schemas, such as one declaring `"type": "string"` and another `"type": "integer"`. `allOf` itself remains a supported keyword in JSON outputs and strict tool use (`strict: true` on tools). Some rules and limits differ on Claude 5.5 and earlier models.